New hires talk to an onboarding assistant across their first ninety days. Its developer condensed the chat in week two, needs to do so again in week six, and is planning to stack the recaps in order at the top of the history.

Stacking is unnecessary with on-demand compaction, a Claude API beta that uses the `compact-2026-09-04` header. A history that already begins with a `compaction` block, the signed summary returned earlier, can be sent again with `"compaction": {"type": "summarize"}`. The response holds a new block that summarizes the old summary together with everything that followed it.

After that, the week-two block is retired along with the messages that came after it, and only the newest block is sent, first in `messages`. Each request carries exactly one `compaction` block. The same step can be repeated later, provided the conversation still fits the model's context window.